**Your Mac worker runs under another account**

Suppose you administer a Mac from your own login while the self-hosted Claude Managed Agents worker (memory stores are in beta) runs as a different user. Copied unchanged, the command below makes you the owner of the memory directory:

```bash
sudo mkdir -p /System/Volumes/Data/mnt/memory && sudo chown "$USER" /System/Volumes/Data/mnt/memory
```

The same care applies to the path. No location besides `/System/Volumes/Data/mnt` has been tested by Anthropic, and picking another requires a matching edit to the `synthetic.conf` line. To fix ownership, put the worker account's name in place of `"$USER"`.